**I pushed `disableAutoUpdates` to our Claude Desktop 3P fleet, yet a developer's plugin still updated. How?**

Two explanations fit. First, timing: in Claude Desktop on third-party (3P), a key that stops automatic plugin updates affects only Code sessions that begin after the key has arrived on the device. A session already running before then can still update plugins. That holds for all three keys: `disableAutoUpdates` set to `true`, `disableNonessentialTelemetry` set to `true`, and `userPluginMarketplacesEnabled` set to `false`.

Second, a user override: a developer who sets `FORCE_AUTOUPDATE_PLUGINS` in their own Claude Code settings switches the Code session updates back on, even with your key in place. Check for both.